# Failures that leave the schedule running

An active scheduled deployment is not always a healthy one. In Claude Managed Agents (beta), a scheduled deployment starts agent sessions on a cron schedule and writes a deployment run for each attempt. Some errors pause the deployment. The three below record a failed run and leave it active.

**Session creation was rate-limited.** The run is written immediately with `session_rate_limited_error`. Nothing is retried, and the next attempt comes at the next scheduled occurrence. This concerns only the creation of the session: once a session is running, it handles rate limits on its own underlying API calls.

**The session can't use async tools.** For a deployment with `async_tools` set to `{"type": "enabled"}`, a run whose session can't use them fails with `session_creation_rejected_error`, and no pause follows. If the failures keep coming, update the deployment to switch async tools off, as in this Python call:

```python
client.beta.deployments.update(
    deployment.id,
    async_tools={"type": "disabled"},
)
```

**A model is retired, on Claude Platform on AWS.** When the deployment's agent version, its advisor, or an agent that it lists uses a retired model, the usual result is an `unknown_error` run at the next scheduled trigger and a paused deployment. On Claude Platform on AWS the deployment stays active, and each scheduled trigger adds a `session_creation_rejected_error` run. That continues until the agent is updated and the deployment is moved to the agent's latest version.

**What this means for alerts.** Webhook events listed under Deployment events report a paused, unpaused or archived deployment without polling. The three failures above involve no such change, so an alert built only on lifecycle events misses them. The outcome of each scheduled run is delivered separately, under Deployment run events.